**Does Claude Code read `settings.json` from a directory I add with `--add-dir`? I put permission rules and hooks in there.**

It reads only two keys. From the added directory's `.claude/settings.json` and `.claude/settings.local.json`, Claude Code picks up `enabledPlugins` and `extraKnownMarketplaces` and nothing else. Your permission rules and hooks in those files are therefore not loaded, because an additional directory grants file access rather than acting as a full configuration root.

The two keys aren't guaranteed either, since there are cases where Claude Code skips them. A plugin enabled in an `--add-dir` directory may therefore fail to load. For settings you want in every project, `~/.claude/settings.json` is one place to put them.